A platform engineer reviewing the merchant agent in Anthropic's repository anthropics/commerce-agents has a practical question: which part of the instructions sent to the model stays the same from call to call, and which part is rebuilt each time a staff member sends a message?

The answer is in `prompt.py` of the `merchant_agent` package, which splits the prompt between two functions. `build_static_system` produces the static system prompt, and that part is cached. `build_dynamic_context` produces the context built per request, and that part is fenced. The package's fence, named `merchant_data`, lives in `fencing.py`. When tracing why some content changes between requests, she reads `build_dynamic_context`; for the text that is cached, she reads `build_static_system`.